**Connect token and setup token: which one a running tunnel keeps**

The connect token and the setup token of a Claude Enterprise MCP tunnel have different lifespans in a Docker Compose install. The stack keeps the connect token in `data/connect-token`. The setup token lets the setup component add a certificate authority (CA) through the tunnel certificate API, which is in beta, and neither the running install nor its certificate renewals need it afterward. With the **Setup token** certificate option, have it revoked as soon as setup passes. Until revocation or expiry, whoever holds it can add or revoke a CA on the tunnel.